**A rewrite that stretches over a very long run**

Rebuilding the simulation core of a harbor-management game is the hardest job on a two-person team's list. It involves many dependent steps that an agent has to carry from start to finish. The team already uses Claude Sonnet 5.5 for everyday fixes and wonders whether to assign it this job too, with effort, the control for how much the model thinks, pushed to the top.

Work like this is long-horizon: the model pursues one goal over an extended sequence of steps. For the hardest long-horizon work, an Opus model is a better choice than Claude Sonnet 5.5, so the rewrite should go to one.

Claude Sonnet 5.5 can keep the team's ordinary agentic coding, starting at `medium` effort for well-specified tasks and moving to `high` for harder or longer ones.